**My script treats `model` as a string when it reads a Bedrock Managed Agents agent. Is that a safe assumption?**

No. In the example response of the Get Agent (Amazon Bedrock) endpoint of the Claude API beta, `model` is an object with four keys: `id`, `effort`, `inference_geo` and `speed`.

```json
"model": {
  "id": "us.anthropic.claude-sonnet-5-5",
  "effort": {
    "type": "low"
  },
  "inference_geo": "inference_geo",
  "speed": "standard"
}
```

The model identifier, `us.anthropic.claude-sonnet-5-5` in this case, sits in `model.id`, so point your script there. `effort` is itself a nested object, `{"type": "low"}`, and `speed` is the string `standard`.